Panther deploys every new instance of its cloud security monitoring platform in a separate AWS account. CEO William Lowe put it this way in Anthropic's case study on Panther's use of Claude in Amazon Bedrock: "Each new Panther instance deploys in its own AWS account, providing true isolation while maintaining consistent security controls." Lowe also credited account-level integration with making things faster.